**`bg-user-message`, `text-user-message`, `bg-assistant-message`, and `text-assistant-message`**

These four names are message colors for a Claude Code mod, a plugin whose code hooks into Claude Code. They color messages in the Claude Desktop app's Code tab: the `bg-` names set the bubble and the `text-` names set the text, for the user's messages and for Claude's replies respectively. A mod adds them to `inputs.light` and `inputs.dark` in the theme that `makeColors` returns, so each mode gets its own values. If the mod also passes `style` to `$.theme.set`, `color` and `backgroundColor` on the matching `UserMessage` or `AssistantMessage` take precedence, so remove those first.